Policy keys in Claude Desktop on AWS, Google Cloud, and Microsoft Foundry are set per surface: chat, Claude Cowork, and Claude Code each have their own. Admins use them to decide who gets what, and when. Anthropic's June 22, 2026 example gives non-technical teams chat and Claude Cowork and gives engineering Claude Code, then broadens access as teams adopt each surface. An organization's hard-deny rules apply across every tab.